A hardware store chain's paint advisor lists three supplier sites as its approved sources, yet only two ever show up in its search results, and opening a page on the third produces an error. The agent's own settings look right.

An organization-wide list may exclude that supplier. In Claude Managed Agents (beta header `managed-agents-2026-04-01`), domain settings on the Claude Console's Capabilities page work together with an agent's per-tool `allowed_domains` or `blocked_domains` lists. For `web_search`, the agent receives only results that both the organization's restrictions and the agent's list allow; the others are left out. For `web_fetch`, a URL excluded by any of the lists yields an error result to the agent.

Naming the supplier on the agent cannot override the organization. Compare the two levels, checking the organization's web search and web fetch settings separately.